Host containment is a context entry in `autoMode.environment` that requires Claude Code v2.1.257 or later. It defaults to an ordinary developer machine or CI runner with open internet. When Claude Code runs in a container, VM, or pod that has an egress allow-list or neighbors it must not touch, the entry should name the allowed hosts, state whether the cloud metadata endpoint should be reachable, and give the cloud project, cluster, or registry the task uses and under what identity. The auto mode classifier blocks requests for the host's own credentials until the entry names that identity.